A company that both sells and buys gets its two Commercial Counsel playbooks in two passes. Sales comes first because it mostly involves the company's own paper and is usually the smaller surface; running `/commercial-legal:cold-start-interview --side purchasing` adds the other. In between, the practice profile shows `**Active side:** sales` plus a note that purchasing is pending, and it changes to `**Active side:** both` once each side has content. When the paper doesn't reveal which side a contract falls on, the review skills ask. This sequence is set by the `cold-start-interview` skill of `commercial-legal` in Anthropic's GitHub repository anthropics/claude-for-legal.